**Some of our users have a huge pile of past agent conversations. Do I have to put all of them in the picker at once, or can the Claude Agent SDK hand them over in chunks?**

You can page through them. In the Python Claude Agent SDK (session management functions arrived in `claude-agent-sdk` v0.1.51), `list_sessions()` takes `limit` and `offset` arguments for long histories. Results are sorted newest first, so the first page holds the most recent conversations. With pages of 20 sessions, this call fetches the second page:

```python
from claude_agent_sdk import list_sessions

page_2 = list_sessions(directory=DEMO_DIR, limit=20, offset=20)
```

`DEMO_DIR` here is the project directory whose sessions you are browsing. A session picker typically loads the first page when it opens and requests further pages as the user scrolls down.